Gareth runs a small bicycle repair shop and drafts supplier emails and price lists with Claude Pro. He has avoided paying to continue past his limit because he worries it will push back the moment his regular allowance returns, leaving him paying out of pocket for longer.

Usage credits, the pay-as-you-go option on Claude's Pro, Max, and Ultra plans, don't change when limits reset. Any session limit still resets every five hours, and weekly limits still reset once a week, whether or not he spent credits in between. If Gareth exhausts his session allowance and keeps working on usage credits, billed at standard API rates, the five-hour reset arrives on its usual timing. The same holds for the separate Fable weekly limit on Max and Ultra plans.